Kofi's robotics team already records test outcomes in a file with its own name and layout. He wants to stop an agent from updating those outcomes without checking evidence first, but he does not want to restructure the file.

He doesn't have to. The verify gate (`verify-gate.sh`) is a Claude Code hook in Anthropic's repository anthropics/cwc-long-running-agents, and it guards a results file that the user creates in the project. The default name is `test-results.json`, and `RESULTS_FILE` overrides that name.

The file can have any shape. The hook only cares about two things: that the file exists, and that the agent opened evidence, such as a screenshot or console log, before touching it. Kofi sets `RESULTS_FILE` to his team's existing file and leaves its layout as it is.